**How to plan the screens for a connector's Claude sign-up**

These steps suit a product team whose remote MCP connector has a Verified listing and will offer Claude as a sign-in option, which is in beta. They cover a new user who selects **Continue with Claude** while adding the connector.

1. **Decide whether to open with your own page.** You may show one, such as a "Continue with Claude" page, before Claude's approval page if you want people to see your site first. Skipping it is allowed.
2. **Account for Claude's approval page.** It shows your OAuth app's name along with the details that the app requests.
3. **Prepare your sign-up steps.** They follow the approval page and include your privacy policy and terms. Behind them, your authorization server takes the ID token it obtained from `auth.claude.com` and uses it to find the person's account or create one.
4. **Show your permission screen.** Here the person allows Claude to access their account with you.
5. **Hand the person back.** After access is allowed, your server returns its own authorization code to Claude, completing Claude's request in the usual way. The person arrives in Claude with your connector connected.

The result is one flow that covers both signing up and connecting. People who found you in the Connectors Directory or through a chat suggestion become your users from inside Claude, and drop-off at sign-up falls because nobody has to create a separate login. The same sign-in option can also work in your app or website, giving people one login across them.